**Q: Need a mock Claude Messages API reply for unit tests. What does a normal, finished one contain?**

This fixture represents a response that completed naturally:

```json
{
  "id": "msg_01234",
  "type": "message",
  "role": "assistant",
  "content": [
    {"type": "text", "text": "Here's the answer to your question..."}
  ],
  "stop_reason": "end_turn",
  "stop_sequence": null,
  "stop_details": null,
  "usage": {"input_tokens": 100, "output_tokens": 50}
}
```

Note that `content` is an array of blocks rather than a plain string, and each text block has a `type` and a `text`. The `stop_reason` field says why generation stopped, and `"end_turn"` means Claude finished naturally. In this example, both `stop_sequence` and `stop_details` are `null`. The `usage` object reports token counts as `input_tokens` and `output_tokens`. The `id` identifies the message, `type` is `"message"`, and `role` is `"assistant"`.